Questions about Braze catalogs are served in Claude by tools at three levels: the catalogs themselves, the items, and a single item. The corresponding names are `get_catalogs`, `get_catalog_items`, and `get_catalog_item`. This set is part of the Braze connector, which the Claude marketplace lists for Braze marketers at claude.com/marketplace/plugins/braze.